A shared persistent storage layer, such as PostgreSQL, Redis or DynamoDB, is one approach examined in SEP-2322, a Model Context Protocol (MCP) proposal created 2026-02-03 and now Final. It lets several server instances connect an elicitation response, meaning the client's reply to a server's request for input, with the original tool call running elsewhere. The proposal called this approach extremely expensive, particularly for ephemeral tools. Those tools accumulate no server-side state, so something like a weather tool may have no such layer to begin with.